**Got an `mcp_tool_policy_updated` record where `tool_name` is `*`. Bad data?**

No, the asterisk is a meaningful value. In the Compliance API activity feed (GET `/v1/compliance/activities`), the `mcp_tool_policy_updated` activity records that a permission restriction for an MCP tool was set or cleared. Its `tool_name` field normally holds the name of the tool concerned. When the change was made to the default for the whole MCP server instead of to one named tool, `tool_name` is `*`. A report that groups these activities by tool should treat `*` as the server-wide default of the server given in `mcp_server_id` and `mcp_server_name`, not as a tool that is literally called `*`.